**Is resumption further along on any cloud than on the others?**

*I assumed Resumable Messages would be stable somewhere, maybe Foundry or Google Cloud. Where does it stand?*

It is in beta everywhere it is offered: the Claude API, Amazon Bedrock, Claude Platform on AWS, Claude Models on Google Cloud (Anthropic managed and Google managed), and Microsoft Foundry. The feature, which continues a paused Claude turn in a later request, is provided under your agreement with Anthropic, such as the Commercial Terms of Service, and the Beta Services section of the Service Specific Terms. Amazon Bedrock has two restrictions. AWS GovCloud doesn't have the feature, and bedrock-runtime supports it through InvokeModel only, not Converse.